Anthropic SDK tracing, the SDK's OpenTelemetry feature, emits a span for each request that the SDK sends. In Managed Agents, session events are a concrete case: every event your application sends to a session goes out as a request, and the SDK traces it. The spans are created in your application, and your OpenTelemetry exporter delivers them to your observability platform. This works for Managed Agents on the Claude API, Claude Platform on AWS, and Claude Models on Google Cloud (Anthropic managed), with all models.